**Q: I gather custom-connector wants one specific data flow from me rather than a general "connect our ERP." Is that so, and what does a good request look like?**

Yes. Step 2 of the Claude for Manufacturing `custom-connector` skill scopes the need before looking at access at all. It describes "Connect our ERP" as unbounded and unbuildable. Its example of a buildable request is a single flow tied to a purpose: "Pull closed work orders with actual cost, so `quote-build` has real cost history," where `quote-build` is the plugin skill being unblocked. The inputs it looks for are what data comes out or what action goes in, how often, and which skill it serves.